**Steps to reach your identity provider through a proxy by name (Claude apps gateway)**

To have a Claude apps gateway on v2.1.331 or later reach your identity provider (IdP) through a forward proxy by name, prepare the proxy first. Allow the IdP's hosts, and block any name that resolves to a cloud metadata, link-local, loopback, or `0.0.0.0` address, since the gateway will stop checking. Confirm that proxied IdP URLs use `https`, or expect an `ECONNREFUSED_SSRF` error, and that neither `NO_PROXY` nor `no_proxy` covers a host from the discovery document. Then turn on the two settings, `oidc.use_proxy` in `gateway.yaml` and `CLAUDE_GATEWAY_IDP_CONNECT_BY_HOSTNAME` in the environment:

```yaml
oidc:
  use_proxy: true
```

```bash
export CLAUDE_GATEWAY_IDP_CONNECT_BY_HOSTNAME=1
```